`input_transformations` is the array that lists thinking blocks the Claude API dropped, or let through despite a mismatch. It appears beside `usage` in a Messages response from a model that supports thinking, when the request sends the beta header `anthropic-beta: thinking-binding-controls-2026-08-01`. Token counting on the Claude API returns no `input_transformations`. Its response omits dropped blocks from the count but doesn't say which blocks those were.